**Deleting a Claude Academy completion badge**

Completion badge deletion isn't yet a self-service action in Claude Academy. A learner who wants a badge removed messages support through the support messenger in the corner of the page, and support deletes it. The deletion is permanent, and the link that was shared for that badge stops working. Course progress is retained, which lets the learner claim a new badge later. That new badge comes with a new link.